**Q: I found DECLARED-USE-CASE.md in the Binder Gauntlet folder. Can I submit it as written?**

No, it is a template to adapt. The file `binder-gauntlet/DECLARED-USE-CASE.md`, part of the Binder Gauntlet guide in Anthropic's GitHub repository anthropics/life-sciences, holds a model statement titled "computational design and in-silico screening of protein binders". A declared use case is the statement of intended work that an organisation gives to the program providing its model access. The file explains that the program reviews an organisation's traffic against that declaration, so the wording has to be accurate for your organisation in particular. You adapt the bracketed parts, such as the organisation or department and the number of named staff, and you must not widen the statement to cover work you are not doing.